**One document set, two kinds of question**

Asking for an overview of a text differs from asking about a particular detail in it. The Claude Cookbook's Python notebook on routing LlamaIndex queries with Claude, published March 1, 2024, prepares for both by indexing identical documents twice. Requests for specific context are meant for a `VectorStoreIndex`. Requests for a summary are meant for a `SummaryIndex`. Each is created through its `from_documents` method, and `llama_index.core` exports both classes.

```python
from llama_index.core import SimpleDirectoryReader
from llama_index.core import SummaryIndex, VectorStoreIndex

documents = SimpleDirectoryReader("data/paul_graham").load_data()
vector_index = VectorStoreIndex.from_documents(documents)
summary_index = SummaryIndex.from_documents(documents)
```